# Configuration review: a proposed custom role for a Claude Enterprise organization

An administrator on a Claude Enterprise plan drafted this plan for a new custom role and asked a colleague to review it.

```
Name:              Standard Access
Groups:            All Users
Capability access: All generally available
Goal 1:            New features wait for our decision
Goal 2:            Members have computer use
Goal 3:            Everyone gets the same default model
```

**Goal 1 conflicts with the chosen option.** A role set to "All generally available" picks up new capabilities automatically as they launch, and so does a role set to "All capabilities." The option that limits a role to the capabilities you pick is "Only selected."

**Goal 2 isn't assured.** Computer use, a beta capability that lets Claude see the screen and use the apps a user allows, comes with "All capabilities." Roles set to "All generally available" don't include it, unless they're left selected when you turn computer use on. It is also reaching organizations gradually. Moving to "All capabilities" would meet this goal but break Goal 1, so use "Only selected" and select computer use.

**Goal 3 belongs in the models step.** There you select the models the role can use. A default model is optional, as are a default effort level and a maximum effort level for each model.

**The plan skips two steps.** Creating a role also involves configuring admin permissions and connectors, so decide on those beforehand.

**Revised procedure.** Go to **Organization settings > Roles**, click "Add role," enter the name, and select the All Users group. Configure capabilities, permissions, connectors, and models, then click "Save role." Confirm that the members' role is set to "Custom," since custom roles don't affect members with the User, Admin, or Owner role.